Knowing a Claude API error code gives a good clue to its SDK identifier, because each code has a class or constant named after it. Take the monthly spend cap code, `enforced_spend_limit_reached`, in the latest SDK versions. Rust and Go refer to it as `ErrorCode::EnforcedSpendLimitReached` and `anthropic.ErrorCodeEnforcedSpendLimitReached`. C#, PHP and Java use the `Exception` suffix: `Anthropic.Models.AnthropicEnforcedSpendLimitReachedException`, `Anthropic\EnforcedSpendLimitReachedException` and `com.anthropic.models.EnforcedSpendLimitReachedException`. Ruby (`Anthropic::`), TypeScript (`Anthropic.`) and Python (`anthropic.`) share the class name `EnforcedSpendLimitReachedError`.